# A Conversation About OAuth and SSO for MCP Tunnels

*Two engineers are preparing a first MCP tunnel on Claude Platform.*

**Priya:** Can we start today?

**Tomás:** The feature is in research preview, so we request access first at claude.com/form/mcp-tunnels.

**Priya:** I read that connections are outbound-only, traffic is encrypted end to end, and IPs are validated. That sounds finished.

**Tomás:** Those are the architecture's defaults, and they are strong. How secure our stack ends up also depends on how we configure and run it. Identity is a good place to begin, because it shows up twice.

**Priya:** Twice?

**Tomás:** Once on the upstream MCP servers, the ones behind the tunnel. Each should require OAuth, following the MCP authorization spec.

**Priya:** The tunnel authenticates the transport already. What does OAuth add?

**Tomás:** Defense in depth on top of that transport authentication. It also lets us authorize individual users at the data layer.

**Priya:** And the second place?

**Tomás:** The Claude Console, where tunnels, federation rules and service accounts are managed. If we enable SSO for the organization, our identity provider's session controls are enforced on the admins who can change them.

**Priya:** So OAuth is configured on the servers, and SSO covers the people administering the tunnel. Could we skip one?

**Tomás:** Both are recommended, and they protect different things.

**Priya:** My inventory server also has some debugging tools that I never removed.

**Tomás:** Take them out before we connect it. A server should expose only the tools and data that its purpose requires, so an inventory server offers inventory tools.